When a user asks Claude Code to create, build or generate a Salesforce Flow, such as a Screen flow, an Autolaunched flow, or a Record-Triggered flow (before- or after-save), the Salesforce Development plugin has a skill meant for that request. The generation goes through an MCP tool called `execute_metadata_action`. The skill that uses this tool to produce flows is `automation-flow-generate`.